Building any business app in minutes is a claim that monday's Claude Marketplace listing makes for one of the product's tools. The apps it produces are described as live and working, starting from the customer's ideas and built on the customer's own data. The tool, part of the monday AI workspace, is called monday vibe.